**Auditing a codebase for deprecated Bedrock model IDs**

To find deprecated Claude models in code that calls Amazon Bedrock's `bedrock-runtime` endpoint, search for three base IDs. `anthropic.claude-opus-4-1-20250805-v1:0` takes only the `us` prefix and is Claude Opus 4.1. `anthropic.claude-opus-4-5-20251101-v1:0` takes `global`, `us` and `eu`, and is Claude Opus 4.5. `anthropic.claude-sonnet-4-5-20250929-v1:0` takes all five prefixes (`global`, `us`, `eu`, `jp`, `au`) and is Claude Sonnet 4.5. No other model in Anthropic's Bedrock table carries the deprecated label.